**Prompt Review: Revising a Claude Cowork Request**

A finance manager drafted this prompt for Claude Cowork:

> Put together a revenue forecast.

A reviewer checked it against the three things a good Cowork prompt should name: the deliverable, the inputs, and any additional specifics or nuances Claude needs.

*Deliverable: missing.* "A forecast" says nothing about format or length. Phrases such as "a slide for the QBR" or "a one-page brief" tell Claude exactly what to build, and spelling this out avoids having to regenerate a result in the wrong shape.

*Inputs: missing.* The prompt gives no folder, channel, date range or application. Cowork's output depends on the context it is pointed at, so leaving these unstated limits the quality of what comes back.

*Nuances: missing.* The manager knows that the company opened new sites last year and that leadership wants scenarios, but Claude might not see either point. Insight that comes from the user's own expertise belongs in the prompt.

The revised version reads:

> Build a slide for the QBR with a revenue forecast. Use the spreadsheets in the Sales folder covering the last four quarters. I want to see base, best, and worst case scenarios that also account for the 3 new locations we opened in Q3 last year.

The last sentence does two jobs. It directs Claude toward the kind of output wanted, and it supplies a fact about the business that changes the numbers.

The manager remarked that the revision took longer to write than a chatbot prompt would. That is expected with Cowork. The extra effort moves the back-and-forth to the front, before Claude starts, where it replaces several rounds of follow-up requests later.